How an agent plans, manages memory, selects a model, or orchestrates its work is an internal choice of a framework or runtime. Someone who wants a general-purpose agent framework built or standardized will find that this is out of scope for the Model Context Protocol (MCP) community group devoted to agent interoperability. That group, the MCP Agents Interest Group, looks at behavior where systems meet over MCP, not at what happens inside a host or server implementation.